**Q: Which language should I write the server in for a Claude Desktop `.mcpb` extension?**

Node.js is strongly recommended for the local MCP server inside an MCP Bundle (MCPB, the `.mcpb` format that Claude Desktop installs as a desktop extension). There are three reasons.

First, Node.js is included with Claude Desktop on both macOS and Windows, so your users need no separate runtime. Second, it has the best compatibility and reliability with Claude Desktop. Third, it has extensive MCP SDK support; the SDK for building your stdio server is the npm package `@modelcontextprotocol/sdk`.

Settle on the language, along with your target platforms, before you start building the bundle.